**Letting Claude retry, ask, or explain when a tool call goes wrong**

A developer wants an agent on `claude-opus-5-6` to fix a badly formatted date by itself, to check with the user when the request is unclear, or to say plainly that a calendar limit prevents the booking. All three responses depend on Claude seeing what failed. The application supplies that information through the Claude API by returning the error text as the `content` of a `tool_result` block, the block that carries a tool's outcome, and marking the block with `is_error: true`.